**Decision guide: where a problem value goes on the claude-for-manufacturing intake form**

The `customer-inquiry-intake` skill in the claude-for-manufacturing plugin turns a customer's request for quote (RFQ) into an intake form for `quote-build`. When a value is doubtful, the intake form contract gives it a specific place.

*Can the spec be read?* Record it in `specs` with the `reading_basis` that fits: `printed_callout` when it is printed against the feature on the drawing, `general_note` when it comes from the drawing's general tolerance note, or `from_text` when only the RFQ text or a written spec states it.

*Is it on the page but illegible?* Use the fourth value, `unreadable_flagged`. Leave `nominal` and `tolerance` null, and the line goes for human review. Do not fill in a tolerance that is typical for that kind of feature. The contract does not permit it and offers no `reading_basis` value for it.

*Was the field never stated?* Add it to `missing_register`. Every entry requires `line_no` (an integer or null), `field`, `why_it_matters` and `should_have_come_from`.

*Was it stated more than once, with different values?* Add it to `ambiguous_register`, which requires `line_no`, `field`, `why_it_matters` and `values_found`, where each conflicting value carries its own `source_ref`. The contract keeps the two registers apart because an unstated field needs a question to the customer, while a contradictory one needs a decision.

*Does the customer have to answer something?* Write `open_questions` as email text that could be sent as it stands, not as a bulleted list of field names. When the estimator says they sent the questions, `questions_sent_at` and `questions_sent_by` are set. Both are required once Gate 1 of Chain 1 (RFQ to quote) is passed, and the stale clock starts at that point.